A freelance journalist added a web toolkit to Claude last night, and this morning none of its tools respond. She cannot tell whether the toolkit was never registered properly, whether her login failed, or whether the connection is down.

In the TinyFish plugin for Claude, the component for this problem is `doctor`. It diagnoses and repairs a TinyFish setup in three areas: MCP registration, auth and connectivity. Those three areas match the three suspects on her list, so she does not have to guess which one to investigate first. For the configuration checks, the plugin's `doctor` runs the doctor that is built into the TinyFish CLI, TinyFish's command-line tool. If she wants to pass the result on, the plugin's `feedback` component can file a doctor diagnostic report.